**What `model_json_schema()` generates for a strict tool**

Pydantic's `model_json_schema()` turns a Python class into a JSON Schema that can be a tool's `input_schema` under strict tool use in the Messages API. The config entry `"extra": "forbid"` becomes `"additionalProperties": false`, which strict tool use requires. A field declared as `pe_license_number: str | None = Field(pattern=r"^PE-\d{5}$")` becomes an `anyOf` with two options, a string with that pattern or null. The output below is trimmed to that one field.

```json
{
  "additionalProperties": false,
  "properties": {
    "pe_license_number": {
      "anyOf": [
        {"pattern": "^PE-\\d{5}$", "type": "string"},
        {"type": "null"}
      ],
      "title": "Pe License Number"
    }
  }
}
```